`repository_renamed` is an HTTP 400 error code in the beta Claude Tag API. It means that an added entry is a former name of a repository that is available to the organization. Its details, of type `BetaRepositoryRenamedErrorDetails`, carry a map called `current_names`, in which each such entry as sent points to the repository's current entry.

```
BetaRepositoryRenamedErrorDetails
  current_names: map[string]
  error_code: "repository_renamed"
```